**Calling Get Skill with curl on the Claude API**

Get Skill, the Claude API endpoint that returns one skill by ID, can be called from a shell with curl against `api.anthropic.com`. The variable `SKILL_ID` holds the skill's identifier, and `ANTHROPIC_API_KEY` holds the API key, which is sent as a Bearer token in the `Authorization` header.

```bash
curl https://api.anthropic.com/v1/skills/$SKILL_ID \
    -H 'anthropic-version: 2026-10-21' \
    -H "Authorization: Bearer $ANTHROPIC_API_KEY"
```